**Which curl flags authenticate a user profile creation on Claude Platform on AWS? I was about to paste in my Anthropic key as a bearer token.**

Claude Platform on AWS authenticates the beta Create User Profile call with AWS SigV4 request signing rather than a bearer API key. Pass `--aws-sigv4`, your access key pair through `--user`, and the session token as a header:

```bash
curl https://aws-external-anthropic.$AWS_REGION.api.aws/v1/user_profiles \
    -H 'Content-Type: application/json' \
    -H 'anthropic-version: 2026-10-21' \
    --aws-sigv4 "aws:amz:$AWS_REGION:aws-external-anthropic" \
    --user "$AWS_ACCESS_KEY_ID:$AWS_SECRET_ACCESS_KEY" \
    -H "x-amz-security-token: $AWS_SESSION_TOKEN" \
    -H "anthropic-workspace-id: $ANTHROPIC_AWS_WORKSPACE_ID" \
    -d '{"metadata": {}, "name": "Example User"}'
```

Anthropic's example also names the workspace with the `anthropic-workspace-id` header, as above. `$AWS_REGION` appears in both the hostname and the signing string.